**Q: I always assumed Anthropic staff could browse our Claude Science desktop app conversations whenever they liked, and use them for training. True?**

No. Human review of model-call logs (the retained requests to Claude), published skills, or Compliance API transcripts requires a specific reason. Examples are reviewing content that automated safety systems flagged, responding to a security incident, or meeting a legal obligation. Review goes through a controlled path: access is restricted to personnel whose role requires it and is logged, as the Data Processing Addendum describes. Content reviewed this way isn't used to train Claude models.

Feedback that a member chooses to send is handled separately. Safety feedback sent when Claude's safeguards pause a chat, which includes a copy of the conversation, goes to Anthropic for future improvements to its safety systems.